While tidying his development machine, Oleg finds a Claude Code plugin called `claude-opus-4-5-migration` that he installed some time ago. He wonders whether to keep it, look for a newer copy, or get rid of it.

The plugin is retired, so the right move is to remove it. It came from `claude-code-plugins`, the deprecated plugin marketplace in the `anthropics/claude-code` repository, and the uninstall command names that marketplace after the `@`. Oleg runs this in his shell:

```
claude plugin uninstall claude-opus-4-5-migration@claude-code-plugins
```

This plugin is one of two exceptions in that marketplace; the other is `ralph-wiggum`, which is now `ralph-loop`. Everything else Oleg installed from `claude-code-plugins` can be left alone, since those plugins update from the `claude-plugins-official` repository.